**Q: Someone sent me a URI for a skill on our MCP server. How does my client look it up?**

Send a `skills/get` request, part of the MCP Skills extension (`io.modelcontextprotocol/skills`), with the URI in `params.uri`:

```json
{
  "jsonrpc": "2.0",
  "id": 2,
  "method": "skills/get",
  "params": {
    "uri": "skill://code-review/SKILL.md"
  }
}
```

The example uses protocol revision `2026-07-28` or later and leaves out `_meta` for brevity, but every real request must include the required request metadata. The URI can come from a user, from another skill, or from server instructions. Your client should issue the call only after it has seen the server declare the extension. SDK and host support for the extension is still being implemented, so check what your tools cover.